Which numbers belong in the write-up? A developer speeding up a podcast show-notes generator on the Claude API has timing figures from a dozen earlier eval runs, and is tempted to quote the best one for the winning setup.

In a measured latency search, which weighs many changes on an eval, the reported numbers come from a final re-run instead. The developer starts a fresh full pass, in which all the setups being compared run interleaved over the same tasks. It contains each of the two results (the fastest eligible setup at no more than today's cost per task, and the fastest within the cost limit), up to two setups tied with each result, and the baseline, meaning the current setup. Where some eval tasks were set aside earlier, the re-run uses those tasks. The show-notes report then quotes what this pass measured.